A ferry operator's timetable builder, written in C#, hangs on some runs and quits too early on others, because its author never settled which agent signals mean "we're finished." Claude Managed Agents (beta, under `client.Beta`) has two such events. `BetaManagedAgentsSessionStatusTerminatedEvent` always ends the loop. `BetaManagedAgentsSessionStatusIdleEvent` ends it unless the stop reason is `BetaManagedAgentsSessionRequiresAction`, in which case the client keeps reading. An error event is not an exit: log it and carry on, since a session that gives up sends an idle or terminated event afterwards.

```csharp
// inside: await foreach (var e in stream.Enumerate())
switch (e.Value)
{
    case BetaManagedAgentsSessionErrorEvent error:
        Console.Error.WriteLine(error.Error.Type.Raw());
        break;
    case BetaManagedAgentsSessionStatusIdleEvent idle:
        done = idle.StopReason.Value is not BetaManagedAgentsSessionRequiresAction;
        break;
    case BetaManagedAgentsSessionStatusTerminatedEvent:
        done = true;
        break;
}
if (done) break;
```

Here `stream` is the session's open event stream and `done` is a `bool` that starts false.